**I assumed a 40-turn Claude agent task costs about twice a 20-turn one. My numbers say much more. Is something broken?**

That growth is expected. By default, each turn of an agentic task resends the entire conversation so far: system prompt, tool definitions, and every earlier turn. A 40-turn task sends its first turn 40 times. Task cost therefore grows with roughly the square of turn count, so doubling the turns comes closer to four times the cost.

This is why prompt caching should be turned on before any other cost lever on the Claude Platform. The resending continues, but each resend costs a tenth as much or less. In Anthropic's measurements, caching was usually the largest lever, and it doesn't lower quality.